A gardening advice service keeps its plant handbook in Claude's standing instructions, passed as one string. The developer wants to flag that text specifically for cheaper reuse, but a string has nowhere to attach a flag.

Manual cache control, part of prompt caching in the Claude API, attaches the flag to a content block. Prompt caching stores large context to reduce costs. The `system` parameter accepts a list of text blocks, each a dictionary with `"type": "text"` and the `text` itself. Adding `"cache_control": {"type": "ephemeral"}` to the dictionary marks that block for caching, with a default lifetime of 5 minutes. Using the Python SDK:

```python
import anthropic

client = anthropic.Anthropic()
response = client.messages.create(
    model="claude-opus-5-6",
    max_tokens=16000,
    system=[{
        "type": "text",
        "text": "You are an expert on this large document...",
        "cache_control": {"type": "ephemeral"}
    }],
    messages=[{"role": "user", "content": "Summarize the key points"}]
)
```